**Can I approve agent tool calls by hand without writing a confirmation handler?**

I'm still prototyping with Claude Managed Agents. Copying event IDs into a script every time the agent wants to run bash is getting tedious, and I'd like to answer from my shell.

**Answer:** Use this command:

```bash
ant beta:sessions connect
```

It lets you respond interactively from a terminal. In Claude Managed Agents (beta), a tool call whose permission outcome is `ask` waits for a `user.tool_confirmation` event that allows or denies it. `ant beta:sessions connect` displays the waiting call, and when you choose to allow or deny it, the command sends that `user.tool_confirmation` event for you.